**Why adversarial review in Claude Code catches more**

Adversarial review, the built-in Claude Code step in which Claude spins up a fresh subagent to look over code or another work product, gets its value from the reviewer's independence. The subagent is a separate agent that was not involved in constructing the output. That makes it more likely to catch errors or dangerous assumptions in the work. The benefit is a higher likelihood of finding such problems, not a promise that every one is found.